A plugin ID for Claude Data certified queries in the Compliance API's effective organization settings does not prove that certified queries are on or that the plugin still exists, because the ID persists in the response after either the feature is turned off or the plugin is deleted. A null is also ambiguous: the organization may have picked no plugin, or the ID may never have been recorded. The setting that behaves this way, and that identifies the plugin selected to hold certified queries, is `claude_data_certified_queries_plugin_id`.